A pending tool confirmation can look exactly like a custom tool that nothing serves. In a Claude Managed Agents (beta) session on a self-hosted sandbox, a custom tool call that needs your confirmation does not return, and the session is `idle` with `requires_action` as its stop reason. Because a tool with no worker or client behind it produces that state too, the symptom alone does not prove that the tool's server is missing.